Maintaining a list of approved Mac programs had become tedious for a security engineer, who kept adding one line per program name as researchers reported pieces of Claude Science being blocked. A single rule keyed to the signer covers more ground.

For the Claude Science desktop app on a Mac, an allow-list rule on the Apple Team ID `Q6L2SF6YDW` covers both forms of the app: Claude Science in a browser tab and Claude Science in its own window, which macOS treats as different apps. The same rule also covers the app's helper programs, which are signed with identifiers such as `com.anthropic.claudescience.helper`.

The rule is relevant to the standalone app, which has since closed. Access ended on December 16, 2026, with Enterprise access ending January 8, 2027, and Claude Science is now in Claude.